Lena is a QA engineer who has used Claude only for single questions and answers. She wonders how it could take on longer jobs, such as chasing down bugs or operating software, and wants lessons on that.

The "Agents" module of Claude Academy's "Claude with Amazon Bedrock" course is the closest fit. It begins with "Claude Code in action", then "Enhancements with MCP servers" (MCP stands for Model Context Protocol), "Parallelizing Claude Code" and "Automated debugging". Two lessons follow on Computer Use: one titled "Computer Use" and one titled "How Computer Use works". The last lesson is "Qualities of agents". This module comes right after the Model Context Protocol module, so Lena can study MCP there first, and it is followed by the course's final assessment quiz.